# Decision guide: who fixes a Claude Desktop SSH problem, and what the fix disturbs

Problems in a Claude Desktop SSH session, which runs Claude Code on a remote machine, differ in who can solve them and in their side effects.

| What you see | Who acts | Action | Side effect or condition |
|---|---|---|---|
| A port forward such as `ssh -N -L 3000:localhost:3000 devbox` needs a specific SSH port or key | You | Add `-p` for the port or `-i` for the key | The command stays running |
| That forward prints `open failed: administratively prohibited` | The machine's administrator | Enable `AllowTcpForwarding` in `sshd_config` | You have to ask for it |
| `No route to host` for a device on a remote Mac's local network | An administrator of that Mac | Add the network to the Mac's allowed local networks, followed by a restart | Needs macOS 15.5 or later; opens that network to every program on the Mac |
| `The proxy setting isn’t a valid URL`, or failure after adding proxy or CA variables to `~/.claude/settings.json` on Linux | You | Run `ssh <your host> env` on your computer, then change the variable where it's set | Interrupts running tasks |
| An MCP server from `claude_desktop_config.json` is absent or won't start | You | Enter `/mcp`, select the server in the **MCP servers** dialog, read its status line | The status line gives the reason |

The proxy case needs the most care. A value in a file such as `~/.zshenv`, `/etc/environment` or `~/.bashrc` can win over the one in `settings.json`. Sessions get the edited value after you quit Desktop and end the processes of the helper program that Desktop runs on the remote machine. Leave the `~/.claude/remote/` folder in place.